**Is there a `skills` field at the top level of a Claude Messages API request? I can't work out where Agent Skills are supposed to go.**

They go one level down, inside the `container` parameter. Agent Skills are packages of instructions and code that give Claude specialized expertise, such as building presentations, and the `container.skills` array lists the ones Claude can use for that request. With the Python SDK, this keyword argument to `client.messages.create` makes Anthropic's PowerPoint Skill available:

```python
container={
    "skills": [{"type": "anthropic", "skill_id": "pptx", "version": "latest"}]
}
```

Skills also require code execution, so the same request has to enable the code execution tool in `tools` and use a model that supports that tool, such as `claude-opus-5-6`.